# How Claude Code decides whether to defer MCP tools

An MCP (Model Context Protocol) server gives Claude Code a set of tools, each with a definition that takes up context. Claude Code can load those definitions *upfront* or *defer* them, in which case Claude finds them on demand through tool search. Deferral is the default.

## Model support

Tool search depends on the model. Claude Code uses it with Claude Opus 4, Claude Sonnet 4, Claude Haiku 4.5, and later models. With anything earlier, every MCP tool loads upfront.

Google Cloud's Agent Platform has a higher floor. There, tool search is on by default for Claude Opus 4.5, Sonnet 4.5, Haiku 4.5, and later, matching the Anthropic API. The serving stacks of earlier Agent Platform models reject the beta header that tool search requires, so Claude Code loads all MCP tools upfront for them. In neither case does `ENABLE_TOOL_SEARCH=true` change the outcome.

## The `ENABLE_TOOL_SEARCH` values

Leaving the environment variable unset defers MCP tools, and `true` does the same. Both fall back to upfront loading in three situations: models earlier than Opus 4 and Sonnet 4, the earlier Agent Platform models, and Microsoft Foundry deployments hosted on Azure. The value `false` removes deferral altogether, so all MCP tools load upfront.

Between those extremes is threshold mode. Under `auto`, tools that would otherwise be deferred load upfront as long as their definitions add up to less than 10% of the context window. Once the total reaches 10% or more, tool search turns on, and those tools can remain deferred even if the total drops below 10% again. The form `auto:N` replaces the 10% with a percentage from 0 to 100, so `auto:5` sets the threshold at 5%.